A team building a farm-advice app calls the Claude Messages API over plain HTTP, without an SDK. Growers complain about long waits before any advice shows, and the team is sketching a loop that would poll for partial answers.

Polling isn't necessary. Setting `"stream": true` when creating a Message makes the API deliver the response incrementally over server-sent events (SSE). Every event has two parts: an SSE event name, such as `event: message_stop`, and JSON data whose `type` field matches that name. A piece of text arrives like this:

```sse
event: content_block_delta
data: {"type": "content_block_delta","index": 0,"delta": {"type": "text_delta", "text": "ello frien"}}
```

Because the name and the `type` agree, the app can dispatch on either one. New event types may be added, so the handler should treat unknown types gracefully.